A field technician at a retail chain is handed a Windows PC whose owner says her Claude Office add-in chats vanished. She cannot remember which Office logins she has used on it. The technician wants a quick list before touching anything.

The export script from the claude-for-msft-365-install plugin provides it. Run with no arguments, it only prints what it found:

```powershell
.\scripts\export-addin-data.ps1
```

The output shows which Office account folders exist on the machine, and the script labels each one. This matters because the add-in's storage path on Windows includes the signed-in account. If the chats were created under an account other than the one now signed in, signing back into the original account restores the history without any copying.